**Obtaining a SIP URI for a Zoom Video SDK session**

A SIP URI with passcode for a Zoom Video SDK session is requested by sending POST to `/videosdk/sessions/{sessionId}/sip_dialing`. No GET method is listed for that path in the partner-built Zoom plugin's Video SDK reference, even though the summary there reads "Get a session SIP URI with passcode". The operation ID is `GetASessionSIPURIWithPasscode`.